**MCP Server Cards: discovery before connection**

An MCP Server Card is a publicly accessible, read-only metadata document served over HTTP. It tells a Model Context Protocol client three things about a remote server before any connection is opened: that the server exists, where to connect to it, and which transports and protocol versions it supports. The extension was chartered by SEP-2127, an Extensions Track proposal created on 2026-01-21. That proposal has Final status and is preserved as a historical record of the design as accepted, so later protocol changes are not reflected in it.

A card leaves out the server's primitives, meaning its tools, resources and prompts. The authors chose to ship cards without waiting for the debate on primitives to end, because discovery is useful alone. An end user or an IDE needs the endpoint and the supported versions to install and configure a server, and a registry needs the same information to index one. Neither task depends on knowing the tool list in advance.

Four use cases already work with a card that has no primitives:

- autoconfiguration
- domain-level discovery
- reduced-latency metadata retrieval
- registry integration

A future revision can add primitives once the ecosystem has mechanisms to advertise them safely.

The omission also serves as a safety property. Since a card defines no tools, resources or prompts, a client has no static manifest that it could trust for an access-control or safety decision. Primitives are always validated at runtime through the standard list operations, `tools/list`, `resources/list` and `prompts/list`.